Preparing a board update, the head of technology at a wealth management firm needs a simple way to say how far along the firm is with Claude and what comes next.

Anthropic's guide "The AI Investment Firm" offers an AI maturity curve for this purpose. It has four levels, in this order:

1. Individual tasks
2. Team workflows
3. Department KPIs (key performance indicators)
4. Core business processes

The guide says the model makes the progression visible, showing where a firm stands today and what it needs to do to get to the next level. He can place the firm on one of the four levels in his update, then describe the step that the guide attaches to that level for moving up. At the first level, for instance, that step is having senior people write the team's methods down as skills.